The top-level `system` field of a Claude Messages API request is the normal home for system instructions, and it sits ahead of every message in the conversation. That position suits prompt caching: the system prompt belongs to the stable prefix, so later turns hit the cache. The same position makes the field a poor choice for instructions discovered partway through a session. Editing `system` alters the very beginning of the prompt, which invalidates the cache for everything that follows it.